A language-tutoring service built in PHP has signed up for Claude Platform on AWS. Its developer sees "AWS" and assumes that one of the Amazon Bedrock classes will do, then cannot work out where the team's workspace ID belongs.

Claude Platform on AWS has its own class in the Anthropic PHP SDK: `Anthropic\Aws\Client`. It is available in beta, and it requires the `aws/aws-sdk-php` package as a soft dependency. The workspace can be supplied in one of two ways. The first passes it to the constructor as the named argument `workspaceId`:

```php
// $workspaceId holds the team's workspace ID
$client = new Anthropic\Aws\Client(workspaceId: $workspaceId);
```

The second sets the `ANTHROPIC_AWS_WORKSPACE_ID` environment variable instead. The tutoring team runs staging and production from the same code, so it picks the variable and gives each deployment its own value.